**Keeping program planning documents consistent**

Most people write program planning documents separately and then struggle to keep them consistent. The aim is an evaluation plan that lines up with the logic model, resources that match activities, and strategic decisions driven by the SWOT analysis, with related parts remaining coherent after an update to one of them. Having Claude build everything in a single framework achieves this. That is the integrated approach: one Excel program design toolkit whose sheets connect.